Each Monday, Wen, an e-commerce analyst for a kitchenware brand, has to tell her manager how the company's TikTok advertising did the week before. Part of that advertising is GMV Max, and she wants to know whether she can get those numbers inside Claude along with the rest.

Markifact's listing for the TikTok Ads by Markifact plugin, found in the Claude marketplace, says she can. According to Markifact, its TikTok Ads MCP, which the plugin uses, "pulls reports including GMV Max." GMV Max is the one report type that the listing names, and it falls within the plugin's wider TikTok Ads reporting.

Reporting sits alongside the plugin's other stated jobs of creating and managing TikTok Ads in Claude. If Wen's figures suggested moving a budget, Markifact says the same MCP manages budgets, and that any such change waits for the user's approval.